# Sorting exercise: four secrets, four destinations

A team building a release-notes agent on Claude Managed Agents (beta) has four secrets. A vault is the store from which Managed Agents supplies secrets to a session. Decide where each secret goes, then compare with the answers.

**Card 1: the key for an issue tracker that sandbox code queries.**
It goes in a vault, and the vault's ID goes in `vault_ids` when the session or deployment is created. Pasting it into the system prompt, the agent definition, or a message is never the right choice. If the application held the key and ran the tracker query itself, the agent would need no vault credential for that API.

**Card 2: a stored secret that is exchanged for a third-party access token.**
Do the exchange in your own application and store the resulting token in the vault. When sandbox code performs the exchange with a vaulted secret, the token comes back unredacted.

**Card 3: the GitHub token for the mounted repository.**
Use a fine-grained token with minimum permissions. Sandbox code can fetch from and push to the mounted repository with this token for the whole session. This agent only reads commit history, so the token gets no write access. Write access is for agents that must push.

**Card 4: a Claude API key, proposed so that the agent can start helper sessions.**
The agent does not get it, and the same applies to a Claude API access token. Vault storage does not make it safe, because sandbox code could call the Claude API directly and do whatever the credential allows, including starting or deleting sessions and using web search and web fetch. The agent's tool settings, approvals, and budget do not apply to those calls. In an environment with `limited` networking, such calls work only if `allowed_hosts` lets the sandbox reach `api.anthropic.com`.